**How does delegating actually save context? The reading still happens somewhere.**

*Skeptical here. If a Claude Managed Agents coordinator farms out six log files, all those tokens still get read. What's gained?*

The reading happens, but outside the coordinator's window. In a multiagent session (beta), each delegated piece runs in its own thread, a separate event stream that begins with a fresh context window. The subagent fills that window with its log file, and the only thing that travels back to the coordinator is the subagent's report. Six files become six reports in the coordinator's context, which stays small enough for combining the findings. The threads also run in parallel within the same container, so the six files are processed side by side where a single-threaded loop would take them one after another.